Several log lines came back from a filter, and the developer of a brewery's batch-tracking tools needs to decide whether to tell the team that the connection to Claude Enterprise is healthy. The MCP tunnel runs on Docker Compose and was just moved behind the network's HTTP forward proxy.

The output came from this command, run in the deployment directory:

```bash
docker compose logs tunnel-client | grep -E "relay authenticated|at capacity"
```

On Docker Compose, two conditions make the check pass. The tunnel client's `relay authenticated` lines must list the install's route names, and no `at capacity` line may appear. The first phrase shows that Anthropic accepted the connect token. Because the filter prints both phrases, getting output is not enough by itself, so the developer reads each line. After a pass, a test with a tool call remains.